**Self-test: three eval situations on the Claude API, with answers**

An eval runs cases through variants (different models, prompts or configurations) and a grader scores each output. Decide what is wrong before reading each answer.

**Situation 1.** The expected answer is `12500`. The output is "The total comes to 12,500." A substring grader fails it.

*Answer.* The grader is too rigid, because a thousands separator breaks the match. Normalise the output and the expected answer alike, or list a few equivalent forms that count as correct. Casing, whitespace, units, markdown fences, `4` against `4.0` and a sentence wrapped around the answer cause the same kind of false failure.

**Situation 2.** Variant A shows lower cost and latency than variant B. A's rows contain a large share of cache-read tokens, and B's contain almost none. B also hit several transient errors, and the timer kept running through its retries.

*Answer.* The rig distorts this comparison twice. A ran on a warm prompt cache and B on a cold one, so part of the gap comes from run order, and a material difference in cache-read share should be flagged. Separately, timing that includes retries makes whichever variant met more transient errors appear slower.

**Situation 3.** A coding agent edits a repository. The team proposes a rubric-based LLM judge as the whole score, covering correctness and readability together.

*Answer.* Programmatic checks on the end state of the workspace should carry the score. A rubric or pairwise judge is added over them only for matters of taste that code cannot see: readability, how minimal the diff is, and how good the PR description is.